`GET /v1/compliance/apps/sessions/local/{session_id}/messages` is the only Compliance API endpoint that can return the "Server busy reading large transcripts" 429. The error might appear for a page of a very large local session (one run on a user's machine), with either `order` value. It is neither a rate limit nor a limit on the organization, although its status and its `rate_limit_error` type match those of rate-limit responses. Clients identify it by checking that `error.details.error_code` equals `transcript_read_server_busy`. The message text might be reworded and is not a safe thing to match.